A mid-conversation system message is an entry with `role: "system"` that is appended to the `messages[]` array of a Claude API request. It carries operator instructions, meaning directions from the application, that arrive after a conversation has begun. Typical contents are a mode switch, updated context or dynamically injected state. Support depends on model and platform; Claude Sonnet 5, for one, does not offer it.

```json
{"role": "system", "content": "..."}
```